**50,000 tokens: the lowest threshold for server-side compaction**

50,000 tokens is the smallest trigger value allowed when the Claude API is asked to summarize a conversation automatically. A threshold such as 100,000 qualifies, while one of 30,000 is too low. The limit belongs to server-side compaction, configured through the `compact_20260112` edit under the `compact-2026-01-12` beta. Custom `instructions` and `pause_after_compaction` are further options of that feature. In Ruby, an edit set exactly at the minimum looks like this:

```ruby
{type: :compact_20260112, trigger: {type: :input_tokens, value: 50_000}}
```